**Argument order with `--bg` and no prompt**

Noor has a script that runs `claude -w --bg <name>` without typing a prompt. After an update it sometimes ended with an error.

Claude Code 2.1.359 (January 5, 2027) changed three command forms to exit with an error in some cases when no prompt is typed:

```
claude --teleport --bg <session>
claude -w --bg <name>
claude --resume --bg <id>
```

In each form, `--bg` sits between an option and its value. The fix is to put the value before `--bg`, so Noor rewrites her line as:

```
claude -w <name> --bg
```

The same reordering applies to the other two: the session follows `--teleport` directly, the id follows `--resume` directly, and `--bg` comes after them.